# Ask an Engineer: My Claude Agents Share a Document but Not a Cache

*"I run eight Claude API agents in parallel over the same product manual. Each builds its own prompt, with a different role description ahead of the manual. My usage shows cache writes for all eight and no reads between them. Should I pre-warm each agent's prompt?"*

Pre-warming is unlikely to help here, and the pattern you see has two causes.

First, prompt caching matches the exact bytes of a prefix up to a `cache_control` breakpoint. N parallel workers that each assemble a slightly different prompt over the same context write N separate entries and read none of each other's. Your role descriptions make eight different prefixes.

Second, identical prefixes alone would not fix a simultaneous launch. An entry cannot be read while it is being written; it becomes available only once the first response that creates it begins streaming.

A pre-warm, meaning a `max_tokens: 0` request that writes the cache in advance, is best skipped when the prefix varies per request or user, since nothing shared exists to warm. It is also a poor fit for speculatively warming many distinct prefixes, because each is a ~1.25× write whose cost can exceed the latency saved. The other two skip cases are continuous traffic with requests no more than the TTL (the entry's lifetime) apart, where the call is a pure extra write, and a prefix that is small or below the cacheable minimum.

If input cost dominates your workload, restructure it. Put the manual in a byte-identical shared prefix, with the role text after it, and run fewer parallel lanes. Alternatively, let one worker make eight sequential passes over the manual. Both layouts turn those writes into reads.